# A database insert that fails on some tagged files

A forestry company records which document classifications show up in uploads to Claude. Its table requires both a label ID and a tenant ID, and a few inserts fail on an empty tenant value.

The data comes from file frames, the requests that Inference hooks send an AI security server when file checks (beta) cover an upload. Inference hooks are for Claude Enterprise organizations only. A Microsoft Purview Information Protection label can look like this:

```json
{
  "type": "mip",
  "label_id": "33333333-3333-3333-3333-333333333333",
  "entra_tenant_id": null
}
```

`label_id` is a string: the label's GUID in lowercase, without braces. `entra_tenant_id` is a string in the same form, or `null` when the label doesn't name exactly one tenant as a GUID. The tenant column must be nullable, and IDs stored for comparison should be lowercase and brace-free.